Building an agent for his team, a backend developer wishes he could hand one piece of a job to a helper. The helper would have its own instructions and its own limited tools, work alone, and report back when finished.

Anthropic's term for such a helper is a subagent. The "Skills explained" guide of March 5, 2026 defines subagents as specialized AI assistants with three things of their own: a context window, a custom system prompt and specific tool permissions. They handle discrete tasks independently and return results to the main agent. The guide names two places where they are available, Claude Code and the Claude Agent SDK, so the developer would build in one of those. The separate system prompt supplies the helper's instructions, and the tool permissions set what it may use.